**Which fields do I need to model for the enrollment URL response?**

Three. The Create Enrollment URL endpoint in the beta User Profiles API (`POST /v1/user_profiles/{user_profile_id}/enrollment_url`) returns a `BetaUserProfileEnrollmentURL` object made up of:

- `type`: the object type, always the literal `"enrollment_url"`
- `url`: a string with the enrollment URL to send to the end user
- `expires_at`: a string giving the time when that URL expires, in RFC 3339 format

Since `type` never varies, you can model it as a constant. `url` and `expires_at` belong together, because the link is valid only until the expiry time.

The endpoint creates a Verification Portal link from Claude Platform on AWS. For the Claude API, you create an action URL instead.